Connecting founders with a community is one aim of Anthropic's startup program, as described on October 6, 2026. The Startup Newsletter brings members product and ecosystem news along with a chance to be featured. Events such as Founder House, hackathons and meetups are also open to them, with limited space. Both benefits come with membership in Claude Startups, the program for founders building companies on Claude.